A support team lead at a bicycle rental company is preparing for a weekly review. He wants to look at one repeat customer's tickets, trace the past of a disputed ticket, see some numbers and clear an unread marker. The Zoho Desk plugin for Claude, listed in the Claude marketplace, includes four ticket tools whose names line up with those jobs: `getTicketsByContact`, `getTicketHistory`, `getTicketsMetrics` and `markTicketAsRead`. They are MCP tools, and they come in addition to the plugin's basic ones for creating, reading, updating and deleting tickets. The spelling matters when he checks the tool list. `getTicketsByContact` and `getTicketsMetrics` use the plural "Tickets", while `markTicketAsRead` and `getTicketHistory` use the singular "Ticket".